The `auth` line in the output of `doctor`, the Claude Enterprise MCP tunnel client's command for showing how it connects to Anthropic, reports the connection test. `OK` at its start is a pass. When it starts with `FAIL`, rerun the command before changing anything, since a deployment at Anthropic can cause a brief failure. A repeat failure is the signal to check the forward proxy's address and its settings, and to look up the message among the tunnel client errors.